**Serena only really covers Python and JavaScript, right?**

No, its coverage is much wider than that. The Serena MCP server, available as a plugin in the Claude marketplace, supports over 30 programming languages according to its listing. Python and JavaScript are among them, and so are TypeScript, Java, Rust, Go and C++. Those seven are named as examples from the larger set. Serena relies on Language Server Protocol integration to deliver what the listing calls precise code understanding, so a team working in Rust, Go or C++ is using languages that Serena explicitly names as supported.